**Gusto `update_payroll`: empty rosters and salaried staff**

`update_payroll` in Gusto sometimes needs two calls, according to the connector notes in Anthropic's small-business plugin. A payroll whose roster has not been materialized shows `employee_compensations` empty and `calculated_at` null. One call with an empty array populates it, and the real call follows:

```
employee_compensations: []
```

The notes also limit which lines can change. Hourly lines are editable only for nonexempt FLSA statuses. An adjustment for a salaried person goes in `fixed_compensations`, under a name that already exists.